Create a key, grant access, put it to use: these three stages let a Claude Platform or Claude Enterprise organization rely on an encryption key stored in a vault it owns in Azure. The first two stages are carried out in Azure, where the key is generated and Anthropic's application is authorized on it. The last stage takes place in Claude. The feature is customer-managed encryption keys, abbreviated CMEK, set up with Azure Key Vault.